**Q: Which ledger-type reports does TRES Finance offer, and what format code does each one need?**

The `tres-report-create` skill in the TRES Finance plugin for Claude Code lists ten reports whose `entitiesType` (report category) is LEDGER. The code is passed as `exportFormat`:

| Report | exportFormat |
|---|---|
| Transaction Ledger | BASIC_RAW_TRANSACTIONS |
| Realized Gains & Losses | EXTENDED_RAW_TRANSACTIONS |
| Cost Breakdown Raw Transactions | COST_BREAKDOWN_RAW_TRANSACTIONS |
| Rollup Breakdown | ROLLUP_BREAKDOWN |
| Ledger Reconciliation | RECONCILIATION |
| Cost Basis Roll Forward | COST_BASIS_ROLL_FORWARD |
| Asset Roll Forward | ASSET_ROLL_FORWARD |
| ERP Pre-Sync | PRE_SYNC_JOURNAL |
| ERP Post-Sync | POST_SYNC_JOURNAL |
| MT940 Statement | MT940 |

Rollup Breakdown needs an extra parameter, `identifier_In`, holding the rollup parent hashes; without it the report is empty.